**Q: Our `disabledBuiltinTools` config lists `ProposeGoal`. Still the right name?**

The current name is `SetGoal`. For third-party deployments, Claude Desktop v6.6395.0 (2026-11-17) changed two settings, `builtinToolPolicy` and `disabledBuiltinTools`, to use the tool name `SetGoal` in place of `ProposeGoal`.

Your existing configuration wasn't broken by that release, because entries that say `ProposeGoal` are still accepted. That goes for both settings. When you write new entries for this tool in either `builtinToolPolicy` or `disabledBuiltinTools`, use `SetGoal`, the name those settings adopted.